A desktop productivity assistant lets users connect a project tracker halfway through a chat. When the tracker's MCP server connects, the developer appends its tools to the `tools` array, and the next request is rejected.

On Claude API models with preserved thinking, such as Claude Opus 5.6, adding or removing a tool in `tools`, other than a deferred one, invalidates the thinking already in the conversation. The `tools` array should stay the same on every request.

The supported route changes the tool set from the end of the conversation. To add a tool, append a `role: "system"` message containing a `tool_addition` block. To remove one, append a system message containing a `tool_removal` block. Either request needs the beta header that applies to the particular case. The same method covers an MCP server or a plugin that connects mid-conversation, as the tracker does here.